claude.ai supports both kinds of Agent Skills: pre-built ones from Anthropic and custom ones that users create. Agent Skills are packages of instructions and resources that Claude uses when relevant. The pre-built Skills, which cover PowerPoint, Excel, Word and PDF tasks, are active when you create documents in claude.ai, and Claude uses them with no setup required.